Files keep disappearing from the listing of an Amazon S3 bucket that a meal-kit company connected to Claude, and nobody on the team wrote a job to remove them. One file also seems to have outlasted others of a similar age.

Both observations fit how customer-owned storage works with Enterprise Frontier Safeguards (EFS, beta). On Claude Platform, Anthropic itself deletes objects under the `slab/` and `media/` prefixes, using the maintenance role, one of the IAM roles that give it access to the bucket.

For `slab/`, the timing depends on an object's whole contents. Anthropic deletes such an object only after everything inside it is past its retention period, so one item that's still within retention keeps the object in place. The team should leave these objects as they are. If the bucket uses `safeguards-data/`, the same prefixes beneath it follow this behavior.